**Handling `mcp_tool_listing` with `match` in Python**

`mcp_tool_listing` blocks lead the `content` of a Claude Messages API response once an MCP connector server has been added mid-conversation (beta). One block appears per server whose tool list the API fetched, so `content[0]` holds a listing and not Claude's reply. Python SDK code should loop over the blocks and branch on `type`. Here `response` is the result of `client.beta.messages.create`:

```python
for block in response.content:
    match block.type:
        case "mcp_tool_listing":
            print(block.mcp_server_name, [tool.name for tool in block.tools])
        case "text":
            print(block.text)
```